Lucía moves from the newsroom's research desk to the audio team. Ben, who maintains the newspaper's internal tools, has to check her entry in one team area, edit it in another and take her out of a third, without touching anyone else.

The Anthropic Python SDK addresses a single workspace member at /v1/organizations/workspaces/{workspace_id}/members/{user_id}, through three methods of `client.organization.workspaces.members`. `retrieve(user_id, *, workspace_id)` sends a GET and `update(user_id, *, workspace_id, **params)` sends a POST, and each returns a `WorkspaceMember`. `remove(user_id, *, workspace_id)` sends a DELETE and returns a `MemberRemoveResponse`. In all three, the user's ID comes first, and `workspace_id` must be passed as a keyword argument, that is, by name.

```python
# client is the SDK client; params holds the request's parameters
members = client.organization.workspaces.members
member = members.retrieve(user_id, workspace_id=workspace_id)
member = members.update(user_id, workspace_id=workspace_id, **params)
removed = members.remove(user_id, workspace_id=workspace_id)
```